**Q: I've hand-coded SVGs before. How does this skill wire figures up for screen readers, and is it only done in the student copy?**

Anthropic's k12-check-for-understanding skill puts `role="img"` on the SVG and points `aria-labelledby` at both the `<title>` and the `<desc>`, which makes a screen reader announce them:

```html
<svg viewBox="0 0 420 110" role="img" aria-labelledby="i1-t i1-d"
     xmlns="http://www.w3.org/2000/svg">
  <title id="i1-t">[what the figure shows, in the terms the item is read in]</title>
  <desc id="i1-d">[enough detail to work the item from this text alone]</desc>
</svg>
```

Identical markup goes in both the student file and the teacher file. A related rule applies to the stem, the prompt text of the item: where the answer depends on a property that only the figure carries, the stem names that property too.